Some forecasts should be handed to a data scientist: those with non-linear trends, those with more than one seasonality, those affected by external factors such as holidays or marketing spend, and those whose accuracy matters for allocating resources. Forecasts should also always carry their uncertainty, stated as a range like 10K-12K signups next month instead of a single figure like 11,234. Both the escalation triggers and the range rule are instructions to Claude in the statistical-analysis skill, which is part of Anthropic's Data Analyst plugin.